# Worked example: exploring a simulation as an animation in Claude Science

A researcher who has added Claude Science in Claude wants to watch two groups of cells change over time. She keeps her work in the new version of projects (beta), where animations aren't available, so she begins by starting a chat outside the project on her computer.

She asks Claude to run a simulation and then asks for an animation of it. When she selects the result in Claude's answer, it opens as text instead of in the interactive viewer, the panel for exploring results beside the chat. The result is an animation and the chat is her own, so she reloads the page, which is the fix for that case.

With the viewer open, she uses three kinds of control:

- **Time.** She plays the animation once to see the overall change, then pauses it. The middle of the run interests her most, so she drags the slider to that point in time.
- **Detail.** She zooms in on a crowded area. To get numbers, she points to the data and reads the values.
- **Focus.** The two groups overlap, so she selects one group's name in the legend to hide it and studies the other alone. Selecting the name again shows the hidden group.

Before sending the animation to a colleague, she checks the file, because it includes the data that it shows.